**My Python agent was halfway through a long job when it hit the buffer-size error. Can I carry on from there, or do I start over?**

You can resume. With the Python Agent SDK, first call `disconnect()` if you still have a `ClaudeSDKClient` open, since Claude Code keeps running after a `CLIJSONDecodeError`. Then start a new `query()` or `ClaudeSDKClient` with two options set: a larger `max_buffer_size`, and `resume` pointing at the interrupted session. The session ID is `data["session_id"]` on the init `SystemMessage` of the original run.

```python
# session_id holds data["session_id"] from the init SystemMessage
options = ClaudeAgentOptions(
    max_buffer_size=64 * 1024 * 1024,
    resume=session_id,
)
```

Changes that tools made before the error are still in place when the work picks up again.